One agent writes training plans in a marathon-coaching app, and it does the job well alone. The developer still copies some outlines into another model by hand for a sanity check before and after drafting.

Giving the session an advisor in Claude Managed Agents (beta, header `managed-agents-2026-04-01`) builds that check in. The session's primary thread consults an advisor model in the middle of a turn, receives guidance and continues doing the work itself. It fits cases where a single agent should own the task but an advisor's judgment helps at key moments, such as planning the approach or giving a final review.

Three conditions matter. Only the primary thread can consult the advisor. Consultations are billed at the advisor model's rates. Advisor models aren't available on Amazon Bedrock. The advisor is set in the agent's `multiagent` block, under type `multiagent_20261001`.